A deploy script for a board-game rules helper refuses any model name that doesn't end in eight digits. The developer wrote that check when the app ran on `claude-sonnet-4-20250514`, and now it blocks the upgrade to Claude Sonnet 5.6.

The check needs to go, because Claude Sonnet 5.6 has no dated name to supply. Its model ID is fixed: it carries no date suffix, and no separate alias exists beside it. On the Claude API, the one string to send is `claude-sonnet-5-6`. With the Python SDK, a Messages API request names it like this:

```python
client = anthropic.Anthropic()

response = client.messages.create(
    model="claude-sonnet-5-6",
    max_tokens=4096,
    messages=[{"role": "user", "content": "Can two pawns share a square?"}],
)
```

The developer can replace the date rule with an exact match on that ID.